**Q: We still deploy by hand and have no monitoring. I assume the tech-debt skill in Anthropic's Engineering plugin counts those as technical debt even though they aren't code problems?**

That assumption is right. The skill has a category called infrastructure debt, and manual deploys and no monitoring are two of its three examples. The third is no IaC, where IaC stands for infrastructure as code. For this category the skill lists the risk as incidents and slow recovery. Infrastructure debt sits beside five other categories in the tech-debt skill: code, architecture, test, dependency and documentation debt. The skill is defined in `engineering/skills/tech-debt/SKILL.md` in the anthropics/knowledge-work-plugins repository on GitHub.